Permanent archival of a Claude Platform workspace, together with the end of its API keys, is the result when Terraform destroys an `anthropic_workspace` through the beta `anthropics/anthropic` provider. Skills carry a comparable risk. The deletion is not limited to one version, since the entire set of versions is removed when the destroyed resource is an `anthropic_skill`. A plan that proposes destroying either type should be agreed on before it runs.